A client that needs to refer to a prompt argument in code or logic, rather than show it to a person, uses one string field in the MCP (Model Context Protocol) 2026-07-28 schema. The same string also appears on screen whenever the argument lacks a `title`, and earlier specifications treated it as the display name outright. This field is `name` on the `PromptArgument` type, which describes an argument that a server's prompt can accept.